# Troubleshooting brand content drafts in Claude Cowork

**The Marketing plugin isn't available to add.** If an admin manages plugins in your organization, the plugin may not be available yet. It supplies `/draft-content` and other content-production skills, which are built to write from a brief and hold a voice guide, but it is only a starting point. A plain prompt that asks Claude for the campaign's content set works without it.

**The blog post, landing page and emails tell different stories.** Check whether you requested them separately. Put every asset in one prompt, for example "a blog post, landing page copy, a three-email sequence, and ad copy in three lengths." Each piece then pulls from one brief, which keeps the message consistent.

**The drafts contain copy that the brief never supplied.** Add "note anywhere the brief was thin so I know what to fill" to the prompt. Missing inputs come back as an explicit list, so you aren't left searching the drafts for invented material.

**The structure or voice doesn't look like your work.** Drop an example that you like into the working folder, which is the folder on your machine that Claude reads from and writes to. Claude matches the structure and voice of that example.

**The angle is wrong.** Add "draft three versions with different angles" to the prompt, then keep the version that works best.

**You can't tell whether a draft is on brand.** If you have the Marketing plugin, run its `/brand-review` skill, which reviews content against your brand voice, style guide and messaging pillars.